**An alternative to repeated checking or an empty turn**

Once a slow custom tool has been answered with a running result (a reply saying the work is still in progress), Claude may have nothing to do until the output arrives. It could check on the work repeatedly, or it could end its turn with nothing to say. The Claude API's async tools offer a third path, the wait tool, for models that support async tools:

```json
{ "type": "wait_20261101", "name": "wait", "max_wait_seconds": 600 }
```

Add that entry to `tools`. Stopping a wait at 600 seconds is your application's job, because the API only passes `max_wait_seconds` on to Claude.